**The sound wave symbol and "Stop" button in Claude on a computer**

In Claude Desktop or Claude on the web, the lower right corner of the chat window holds the controls for talking aloud. After logging in and starting a new chat, select the sound wave symbol there and begin speaking. Your words fill the chat input automatically, and Claude answers when you are done. Claude does not leave this state after a reply; it continues until you click "Stop" in that corner. These controls start and end voice mode.